Migration fixes that alter tools should be applied in new conversations on Claude Sonnet 5.6. Moving to the `computer_toolset_20260801` toolset is one such fix, and removing `nullable` from a strict tool's schema is another. Tools are among the things the Messages API compares when a thinking block is sent back, along with the system prompt and earlier messages. Changing them in an ongoing conversation can fail that comparison, which returns a 400 error by default on Claude Sonnet 5.6.